Before writing up a speed comparison for a subtitle-polishing tool on the Claude API, a developer opens a blank sheet and wonders which headings to type. Many changes were compared on the tool's eval, and a colleague suggests free-text verdicts.

The measured latency search fixes the layout. Its options table has one row per lever looked at (a lever being a candidate change) and five columns:

```
Option | What it moves | Status | Result: seconds, quality, cost | Note
```

Status accepts exactly four values: kept, dropped, can't tell or not tried. A "not tried" entry always carries its reason. Result holds the ratio to the same pass's baseline with its interval, then quality and cost per task. Note names the route that measured the lever and, for a trade, what is given up. Free-text verdicts don't belong in Status.